**Q: How do I freeze all my Claude Code self-hosted runners on one version?**

For containers, build the image with a pinned version. On a bare host, install a specific version and disable auto-updates.

Before choosing the version, check that it supports every model your sessions use. The 5.6 models, for example, need v2.1.354 or later. If a model requires a newer version than the one you pinned, the server rejects requests for it with "Claude Code does not support this model", and that error names the minimum version you need. Pinning works because sessions run the runner's own binary by default. Self-hosted environments are in public beta on Team and Enterprise plans.